Ben built a gateway rule that allows a warehouse lookup only from one Slack channel. His code skipped the check whenever the channel field was missing, and he wondered if that was safe.

It isn't, because Claude Tag's identity token under Federated agent access doesn't always carry Slack IDs:

- `slack_workspace_id` is present when the request came from a Slack workspace the organization owns, except in cases such as a channel shared with another workspace in the Enterprise Grid.
- `platform`, with the value `slack`, is present whenever `slack_workspace_id` is.
- `slack_channel_id` is present when `slack_workspace_id` is and Claude is acting in one channel rather than a whole workspace.

A rule that needs either Slack ID should refuse a token that lacks it. Ben changes his gateway to reject when `slack_channel_id` is absent, and it still authorizes on `sub`.